Leave a lead-time requirement out of a quote request and the result is a worse bid, which anyone can see right away, so the gap is listed as missing and the user chooses what to do. A supplier building to the wrong print, or a plant carrying compliance exposure, surfaces much later and away from the original mistake. That difference is why Claude for Manufacturing's `supplier-quote-request` skill blocks on revision mismatch and restricted data instead of only warning about them.